A driver chatting with a car-repair app gets one question declined by `claude-opus-5-5`. She moves on to tire pressure, then wiper blades, and each reply is declined as well. The developer first suspects the new questions, but they aren't the trouble.

On the Claude API, a conversation that still contains the declined turn keeps getting refusals from the same model, here `claude-opus-5-5`. The app has three ways out:

- Remove the declined turn from the conversation.
- Rephrase that turn.
- Continue on the model that answered when the request was retried.

If the app holds the conversation in a message thread, the step is to start another thread.